Which size should a virtual display have when Claude is going to operate it? For work in a web application, 1366x768 or 1280x800 fits; for ordinary desktop work, 1280x720 or 1024x768. Past 1920x1080 performance can suffer, and at higher resolutions coordinate scaling has to be accurate. Each capture then travels back as base64 JPEG or PNG, compressed if its size hurts performance and accompanied by details like display state or a timestamp. These are the recommendations for the computer use tool on the Claude API.